When a web page needs a file that sits on the user's device, Claude can supply it during a local Code session by uploading it through the built-in browser of Claude Desktop on third-party (3P). The app must be at version 19.39161.0 or later for this. If an organization uses the Enterprise Admin Console, its users might find that these uploads from Code sessions aren't available to them.